Expenses, margin and AP (accounts payable) aging buckets pulled from QuickBooks should be read from the rows of a report or from the detail call, not from the summary object, which is not to be trusted. The file `shared/quickbooks-report-traps.md` in Anthropic's small-business plugin is the reference cited for this warning. It appears among the "What not to do" rules of the business-pulse skill, published in the GitHub repository anthropics/knowledge-work-plugins.